The `/plugin-dev:create-plugin` workflow in Anthropic's plugin-dev plugin includes a verification checklist in Phase 7, and the user performs it. Three items cover skills and agents: skills load when triggered, user-invoked skills appear in `/help` and execute correctly, and agents trigger on appropriate scenarios. Three more are marked "if applicable": hooks activate on events, MCP (Model Context Protocol) servers connect, and settings files work.